**Choosing the moment to summarize versus using a thread**

A design that needs its own code to pick the exact turn at which Claude summarizes a conversation can't be built on message threads. What a thread can take is one form of threshold compaction, and that is offered on the Claude API, on Claude Platform on AWS and on Claude in Microsoft Foundry. The application-timed summary is on-demand compaction (beta, header `compact-2026-09-04`), and it is not available with threads.